The `CLAUDE.md` file in `anthropic-sdk-csharp`, Anthropic's official C# SDK repository, defines the expected scope of a pull request: one logical change, made against the current default branch. Formatting-only churn goes in its own commit, and that includes line-ending fixes. The guide warns that big mixed PRs tend to get sent back to be split.